As head of a research department, Dr. Okafor signs off on colleagues' card requests and wants to know which named operations would be available if she did it through Claude. Her institute's cards are managed in Pliant, a corporate card and spend management platform. The Pliant connector's listing in the Claude marketplace shows its tools, meaning the named operations that the connector offers. The card and approval tools include:

```
approve_card_request
approve_limit_change_request
assign_card_project
assign_card_team
claim_card_copilot
```

The two names beginning with `approve_` match the kinds of request that the listing says follow the organization's approval rules: card requests and limit changes. The tools appear by name only. Changes made through the Pliant connector require her approval, and Claude only accesses data that her Pliant role permits.